Setup has just finished for a beekeeping supply shop's product-question bot, and the developer opens the Claude Console expecting an empty list. One entry is already there, and he would like to call it "hive-bot" or clear it away.

That entry is the Default Workspace. In Claude Models on Google Cloud (Anthropic managed), setup creates the Anthropic organization with exactly one workspace, and this is it. A workspace holds resources such as files, skills, and batches, and it has an ID that requests refer to.

The Default Workspace is the one workspace that can't be renamed or archived. The developer can use it as it stands, sending requests with its `wrkspc_` ID. If the name matters, he can create another workspace under **Settings > Workspaces** in the Claude Console. Renaming and archiving are available for every workspace other than the default.